Appliance warranty cards arrive as PDFs at a repair scheduling service. The developer has read each file into a base64 string in C# and, used to hand-writing JSON requests, is now looking for where to type the file's media type and encoding so that Claude knows what the string contains.

With the Claude C# SDK, neither needs typing. `Base64PdfSource`, the document source for a base64-encoded PDF, sets `Type = "base64"` and `MediaType = "application/pdf"` automatically. The only value left for the developer to supply is `Data`, the base64 string itself:

```csharp
var warrantyCard = new DocumentBlockParam {
    Source = new Base64PdfSource { Data = base64String },
};
```

`DocumentBlockParam` is the content block that attaches a document to a user message, and `Base64PdfSource` is one of the five types that its `Source` accepts.